A solo founder keeps getting stuck at the very start of projects. She has a rough concept but struggles to turn it into a document that says what the product should do, and she would like a worked example to practice on.

Phase 1 of Anthropic's How We Claude Code workshop covers this step. It is in the `phase-1-exploration/` folder under `how-we-claude-code/` in the anthropics/cwc-workshops repository. The phase is an interview-driven brainstorm, and its output is a product spec, a written description of the product. The example product is a bill-splitting app that needs no account and works through links. The folder ships as a prompt only, so the finished spec is not included. She produces it by running the folder's `PROMPT.MD` herself. Phase 2 then explores visual designs for that spec.